The marketing team has rebranded a product, and the maintainer of its published Claude Code add-on is asked to make the listing show the new brand by Friday. His first thought is to edit the identifier in the listing.

In the `claude-plugins-official` marketplace, that edit would break things. The `name` field of a marketplace entry is an immutable slug, meaning a fixed identifier, and the README of anthropics/claude-plugins-official says that it must not change once the plugin has been published. Users have the plugin installed under that slug, so renaming it breaks their install with a `plugin-not-found` error.

What marketing wants is a different label in the UI, and a separate field exists for that. The maintainer sets `displayName`, or updates it if the entry already has one, and leaves `name` exactly as it was published.